The Anthropic Education Report "How people check Claude's work" (September 2026) found its survey results consistent with its interview findings on barriers to discernment, the checking of AI outputs for accuracy and relevance. Surveyed Claude Academy participants rated their confidence highest for knowing when to verify (mean 3.9 on a 5-point scale) and lower for judging correctness (3.7) and completeness (3.5). They broadly knew that verification was called for; the hard part was doing it outside their expertise. The finding is limited to this self-selected sample.